**Why are there two AWS guides for Claude's customer-managed keys?**

*One is titled AWS KMS and the other Claude Platform on AWS. They look like duplicates to me, so how do I pick?*

They target different products, although AWS KMS holds the key in both cases. Customer-managed encryption keys (CMEK) let Anthropic encrypt certain data at rest with a key you create yourself, and Claude Platform on AWS has a CMEK setup page of its own.

Check the sidebar in the Claude Console. If it shows **Account managed by AWS**, use the Claude Platform on AWS page, where setup requires the Admin role. The general AWS KMS page is for Claude Platform and Claude Enterprise.